`chart-styling` is the Better Stack plugin's reference for chart styling and advanced settings in Better Stack. Among the topics that its listing in the Claude marketplace names are series colors and order, coloring thresholds for number charts, heatmap color categories, gauge bounds, y-axis tuning and custom units. It is one of the skills included with the plugin.